**`phone:read:default_emergency_address` and `phone:read:nomadic_emergency_services`**

`phone:read:default_emergency_address` is the Zoom Phone Dashboard granular OAuth scope for "List default emergency address users", and `phone:read:nomadic_emergency_services` is the one for "List nomadic emergency services users". According to the granular scopes reference of the partner-built Zoom plugin in the anthropics/knowledge-work-plugins repository, each of these read scopes is used with either an `:admin` or a `:master` suffix.

```
phone:read:default_emergency_address:admin
phone:read:default_emergency_address:master
phone:read:nomadic_emergency_services:admin
phone:read:nomadic_emergency_services:master
```